A junior associate at a property investment firm has been told to learn how a few buildings, a metro market and the firm's holdings are doing. He knows what he wants to find out and would like simply to ask for it. The Yardi Matrix plugin in the Claude marketplace addresses this. According to its listing, users can "ask straightforward questions about properties, markets and portfolios to get the answers you need from Yardi Matrix." The three subjects named there match his three tasks: individual properties, whole markets and portfolios. By the listing's account, he would put a plain question about any of them, and the answer would come from Yardi Matrix.